A graduate student is writing an agent workflow in which one stage asks follow-up questions about an earlier draft, while the later stages each do a single job. She wonders whether everything has to live in one long chat. The Claude Agent SDK for Python offers two entry points: `ClaudeSDKClient` suits conversations, and `query()` suits one-shot calls.

The vulnerability detection cookbook of April 22, 2026 uses both. Its threat-model stage starts with a bootstrap turn and continues with an interview, and the interview needs that bootstrap turn in context, so it runs as a multi-turn `ClaudeSDKClient` session. Find, triage and report don't depend on each other's tool transcripts, so they are simpler stateless `query()` calls, with earlier results inserted into the prompt as text:

```python
query(prompt=TRIAGE_PROMPT, options=triage_options)
```

`TRIAGE_PROMPT` embeds the threat model and raw findings, and `triage_options` is a `ClaudeAgentOptions` object.